Three pages at most for the teacher and two pages at most for each student handout: those are the length caps on a differentiated English language arts lesson. The 3-page cap applies to the differentiation plan, which is the teacher-facing document, and the 2-page cap applies separately to each of the three student-ready materials. Both come from the ELA reference of `k12-lesson-differentiation`, a skill in Anthropic's anthropics/k12-teacher-skills repository.